Fallback credit addresses a caching cost that arises when a refused Claude request is retried on another model. A prompt cache belongs to one model, so the retry writes the conversation to the cache of the fallback model, the one taking over. With fallback credit, the part of the conversation that was already cached is billed at the cache read price instead. That read price differs by model.